**My reading is that a ZDR-eligible feature trumps whatever retention rules come with a specific Claude model. True for Resumable Messages?**

That reading is wrong. Resumable Messages, the beta feature that continues a long Claude response across several requests with a resumption token, are eligible for zero data retention (ZDR). The eligibility belongs to the feature. A model that has its own data retention requirements keeps them when you enable resumption, so check the feature and the model separately. How you send the request matters too: message threads and Message Batches aren't eligible for ZDR, whether or not Resumable Messages are in use.